**What kinds of errors show up on a failed deployment run?**

*I'm building alerts for our scheduled agents in Claude Managed Agents and want to branch on the failure reason. What values should I expect?*

Branch on `error.type` in the `deployment_run` record, which Claude Managed Agents (beta) writes for each scheduled or manual trigger attempt of a deployment. A failed attempt carries this field instead of a `session_id`. Example values include:

- `environment_archived_error`
- `agent_archived_error`
- `vault_not_found_error`
- `session_rate_limited_error`

Treat these four as examples and not as a complete list, so give your alerting code a default branch for any other value. Match the strings exactly, including the `_error` suffix that each of these four has.